Treating an approved eval harness as fully locked down overstates what the Claude API skill's runner scaffold checks. Edits to `node_modules/`, or to files never listed in `_state.json.harness_paths`, go unnoticed. Detection covers the runner, a lockfile next to it or in the directory it is launched from, and the listed harness paths. For unattended hillclimb rounds, security rests on the allowlist entry for the runner command. The narrower change check is the sha that `runner-scaffold.mjs` records when the user passes `--approve-harness`.